Coaches in a youth soccer league submit tournament rosters on a fillable PDF. The league's app has Claude inspect the form and write the values straight in, and mistakes surface only when someone opens the finished document.

The app does this through an Agent Skill, a directory holding `SKILL.md` instructions and scripts that Claude runs. The remedy is an intermediate plan file named `changes.json`, validated before anything is applied. The workflow then has five stages:

```text
analyze → create plan file → validate plan → execute → verify
```

Claude analyzes the form, records its intended field updates in `changes.json`, and runs a validation script on that file. If the script reports a problem, Claude revises the plan while the original PDF stays untouched. Execution follows, and a final verification checks the result. The second and third stages are the additions that make the form filling verifiable.